**Q: Checking my budget notes: the Claude Code ROI guide puts Claude Max 20x at $200 a month, right? What about the other plans?**

Yes, $200/month is the price Kashyap Coimbatore Murali's Claude Code ROI guide (anthropics/claude-code-monitoring-guide) lists for Claude Max 20x, which it describes as suited to intensive workflows. The guide gives two other subscription prices for Claude Code users. Claude Pro is a predictable $20/month, and Claude Max 5x is $100/month for heavy development. API users are treated as a separate group with no monthly plan price, because they pay per token. These are the figures as the guide lists them, and it notes that annual discounts may be available for subscription plans.